**Which Claude model convinced Impel, and why?**

Opus 4.5. Impel, the automotive AI company profiled in an Anthropic case study, selected Claude Opus for the multi-step work needed across its engineering and product teams. Chief of Staff Benjy Kest named Opus 4.5 as the tipping point, saying it "felt like the first truly agentic model we had used." His reason was delegation. With Opus 4.5, Kest said, "We could hand off multistep workflows across MCPs and trust it to carry the work through without hardcoding every step." In his account, the team no longer had to script each stage of a workflow in advance, and he compared the experience to learning how to work effectively with a coworker.